**Q: I'm pretty new to looking for mental health care and a bit skeptical, honestly. Before I add Rula to Claude, does the company say anything about whether people actually get better?**

Rula gives one outcome figure in its listing on the Claude marketplace: "95% of patients report making progress on the issues that brought them to Rula." Two details matter when reading it. The number is Rula's own claim, and it describes what patients report about their progress. Rula, whose connector for Claude helps people find a mental health provider, also attaches a caveat to its listing: results may vary based on the patient, the provider, and individual patient conditions. The 95% figure is therefore not a promise about how any one person's care will go.